**Q: How do I find out who created a project with the Claude Compliance API, and why is that information sometimes missing?**

Look at the `user` field in the project's details, which describes the project's creator. It is an object with two strings: `id`, the user identifier in the form of a tagged ID, and `email_address`, the user's email address.

The field can also be null, and there are two causes. Either the creator's account has been deleted, or the creator is no longer a member of an organization that the key making the request may read. Handle the null case before reading `id` or `email_address` from `user`.